**How desktop extensions fit a corporate network**

Desktop extensions for Claude Desktop operate within corporate network boundaries. Each one is an installable package that runs a Model Context Protocol (MCP) server on the user's machine, and it acts with the authenticated context that the user already has. As a result, an organization doesn't need to add firewall rules or set up additional VPN configurations for them.